**A task budget has two sources of deduction per request**

A task budget is the advisory token allowance that `output_config.task_budget` sets for one agentic loop on the Claude API (beta header `task-budgets-2026-03-13`, supported on models including `claude-opus-5-6` and `claude-sonnet-5-6`). On each request, the budget falls by two amounts and nothing else. One is what Claude generates, meaning thinking, tool calls and text. The other is content Claude has not seen before, such as a tool result just appended by the client. Messages resent from an earlier request in the loop fit neither category.